`param.SetJSON` requires Anthropic Go SDK v1.20.0 or later. For rebuilding Claude API request parameters from raw JSON, it is preferred over `param.Override[T](any)`, the more general function for sending a custom value instead of a struct. There are two reasons: `param.SetJSON` does not make you spell out the type parameter, and it states the round-trip intent explicitly. With raw JSON `b` and a parameter struct `params`, the call is:

```go
param.SetJSON(b, &params)
```